**I figured Microsoft Foundry was one platform with one model list. Can I use effort with a Claude Fable model on the Azure-hosted version?**

No Claude Fable model is listed for effort on Microsoft Foundry (hosted on Azure), and no Claude Mythos model is either. The two Foundry hostings have separate lists, and the Azure-hosted one is shorter than that of Microsoft Foundry (hosted on Anthropic). On Azure hosting, the effort parameter, which sets how many tokens Claude spends on a response, is listed for the Messages API only and for seven models: Claude Opus 5.5, Claude Opus 5, Claude Opus 4.8, Claude Sonnet 5.6, Claude Sonnet 5.5, Claude Sonnet 5 and Claude Haiku 5.5. The Anthropic-hosted option does list Claude Fable 5.2, Claude Fable 5.1 and Claude Fable 5.